The `email` query parameter of List Invites (`GET /v1/organizations/invites`, in the Claude API's beta organization API) restricts the results to invites sent to a given email address. It is an optional string in email format. Matching is normalized and case-insensitive, and it works the same way as the `email` filter on the Users list.

```bash
curl -G https://api.anthropic.com/v1/organizations/invites \
    --data-urlencode 'email=user@example.com' \
    -H 'anthropic-version: 2026-10-21' \
    -H "Authorization: Bearer $ANTHROPIC_API_KEY"
```